**Type checker rejects a message helper after upgrading `anthropic` to 2.0.0**

This Python helper for Claude API messages passed type checking with SDK v1 and stops passing with v2:

```python
def to_message(role: Literal["user", "assistant"], text: str) -> MessageParam:
    return {"role": role, "content": text}
```

Since `role` could be either value, the dict fits no single member of the per-role union that `MessageParam` has become. Runtime behavior is unaffected. Branching on the role in the function body satisfies the checker:

```python
    if role == "user":
        return {"role": "user", "content": text}
    return {"role": "assistant", "content": text}
```